**Q: Coming from `jq`, I expected to dig through the page wrapper first when filtering `ant beta:agents list`. What does `--transform` actually receive?**

On list endpoints, Anthropic's `ant` CLI for the Claude API hands your path each item separately, so there is no wrapper to get past. The path is written in GJSON syntax and is applied to the response; for a list, you write it as if you were looking at one record:

```sh
ant beta:agents list --transform name --format jsonl
```

The exception is `--format raw`, where the path runs against the whole page instead of the individual items. Watch out at a terminal too: with no `--format`, list commands open the interactive `explore` view, which ignores `--transform` on lists, so pass a format explicitly.